**`$.ui.invalidate('ui.render')` and the render cycle**

`$.ui.invalidate('ui.render')` asks Claude Code to run a mod's `ui.render` hook again. It is the middle step of the render cycle that every interactive drawing in a Claude Code mod (a plugin with hook code) uses. First a callback such as `onPress` changes state. Next it calls `$.ui.invalidate`. Claude Code then reruns the hook, which builds a new element tree from the new state. In JavaScript:

```javascript
const redraw = () => $.ui.invalidate('ui.render')

Button({
  key: 'tab-two',
  label: 'Two',
  onPress: () => {
    tab = 'two'
    redraw()
  },
})
```